When a three-statement model is run under Base, Upside and Downside cases, the assumptions to flex are revenue growth, gross margin, SG&A %, DSO/DIO/DPO, CapEx %, interest rate and tax rate. SG&A stands for selling, general and administrative expense, CapEx for capital expenditure, and DSO, DIO and DPO for days sales, inventory and payables outstanding. The list is labeled "Key Drivers to Sensitize" in the 3-statement-model skill that Anthropic provides for Claude in anthropics/financial-services.